**Async tools for Claude Managed Agents sessions**

Async tools reached Claude Managed Agents as a beta on December 9, 2026. They let the agent keep working and respond to your messages while its tool calls are still running. You switch them on when you create a session:

```json
"async_tools": {"type": "enabled"}
```

Enabling them changes how your client answers tool calls, so learn the new answering behavior before turning the setting on for an existing client.